**`"replayed": true` and `"replayed": false`**

`replayed` labels each `content_block_delta` as old or new output in Resumable Messages, a Claude Platform beta. The stream of a resuming request sends the interrupted block again from its start. Output that the paused response had already returned is marked `true`, and fresh output is marked `false`:

```sse
event: content_block_delta
data: {"type": "content_block_delta", "index": 0, "replayed": true, "delta": {"type": "text_delta", "text": "An ind"}}

event: content_block_delta
data: {"type": "content_block_delta", "index": 0, "replayed": false, "delta": {"type": "text_delta", "text": "ex speeds up"}}
```

A display skips a replayed delta if it showed that output before.